The scverse quality control guidelines of the single-cell-rna-qc skill, in Anthropic's bio-research plugin, give tissue-specific adjustments for filtering single-cell RNA-seq data. MT% is the percentage of a cell's counts that come from mitochondrial genes. Brain and neuron samples may need a higher MT% threshold of 10-15%. Blood can be filtered more stringently, at 5-8%. Tumor samples often need more permissive thresholds, which the guidelines attribute to biological variation.